**When the model judges how much reasoning a request needs**

A stream of requests often mixes trivial questions with hard ones, and the amount of reasoning each deserves is not known in advance. One Claude thinking mode leaves that judgment to Claude, which determines whether to think and for how long. The developer keeps influence through the wording of the prompt and through the `effort` level, set as `output_config.effort` in the Messages API. This mode is adaptive thinking, and on Claude Sonnet 5.5 it is the default.